**Which models and API support the text editor tool?**

*Is Claude's file editing tool limited to Opus models? And which endpoint do I call?*

There is no such limit: the text editor tool is available on every model. Supported models include Claude Opus 5.6 (`claude-opus-5-6`), Claude Sonnet 5.6 (`claude-sonnet-5-6`) and Claude Haiku 5.5 (`claude-haiku-5-5`).

Access is through the Messages API, at `/v1/messages`. Add an entry like this to the request's `tools` list:

```json
{
  "type": "text_editor_20250728",
  "name": "str_replace_based_edit_tool"
}
```

The `type` value selects the tool version, which should match the model you use. Claude can then view, create and edit text files through commands that your application handles.